**How long should my random values be, and how do I assemble the URL?**

*Python, Sign in with Claude beta. I've been concatenating strings by hand.*

Let `urlencode` build the query. This version uses `secrets.token_urlsafe(32)` for `state` and `nonce`, `secrets.token_urlsafe(64)` for the PKCE verifier, and authlib for the challenge:

```python
import secrets
from urllib.parse import urlencode

from authlib.oauth2.rfc7636 import create_s256_code_challenge

AUTH = "https://auth.claude.com"
CLIENT_ID = "clid_01ABcDeFgHiJkLmNoPqRsTuV"
REDIRECT_URI = "https://app.example.com/claude/callback"

state = secrets.token_urlsafe(32)
nonce = secrets.token_urlsafe(32)
code_verifier = secrets.token_urlsafe(64)
code_challenge = create_s256_code_challenge(code_verifier)

query = urlencode(
    {
        "response_type": "code",
        "client_id": CLIENT_ID,
        "redirect_uri": REDIRECT_URI,
        "scope": "openid email",
        "state": state,
        "nonce": nonce,
        "code_challenge": code_challenge,
        "code_challenge_method": "S256",
    }
)
authorize_url = f"{AUTH}/oauth/authorize?{query}"
```

Substitute your own client ID and redirect URI. Generate new values on each click, store `state`, `nonce`, and the verifier in the user's session, and answer with a 302 to `authorize_url`.